**Q: The score-by-split chart in my hillclimb report: where does its title come from, and which split counts as the main result?**

Both answers are in the `summary` object of the hillclimb `state.json`:

```ts
headline_metric?: string,
test?:  SplitScore,
val?:   SplitScore,
train?: SplitScore,
```

`headline_metric` is the id of the metric that the split scores were computed over, and that value titles the score-by-split chart. If the title looks wrong, check that it names the metric you used for the scores.

The headline result is `test`, which the report shows with confidence interval (CI) bars. `val` and `train` are the same `SplitScore` type. All three are optional, so include only the splits your eval has.